With `max_content_tokens`, the `web_fetch` tool in Claude Managed Agents is limited in how much fetched text it brings into context. The setting takes a positive integer and is written on the tool's entry in the `configs` array of `agent_toolset_20260401`. Its reach ends at text: binary content, PDFs for instance, is not capped. It is not a setting of `web_search`.

```json
{ "type": "web_fetch", "name": "web_fetch", "enabled": true, "max_content_tokens": 50000 }
```